An agent that uses server-side web search may see its history summarized earlier than the conversation's real size warrants. The cause is cache tokens piling up across server-side sampling loops and counting toward the token threshold. This was a known limitation, as of the Claude Cookbook tutorial published November 24, 2025, of SDK-based automatic context compaction, which the Claude Agent Python SDK enables through `compaction_control`. The recommendation was to hold off on it for server-side sampling workflows until a fix addresses the issue. Separately, the same tutorial recommends server-side compaction for Opus 4.6.